**Q: I figured DoorDash's CTO shipped a production feature with Claude Code on his very first try. Didn't it work right away?**

It did not. Andy Fang, DoorDash's co-founder and CTO, told Boris Cherny in Anthropic's Office Hours interview that his first goal was to code actual production features with Claude Code without asking anyone for help. That attempt failed, because he could not get the agent to understand how to configure his local environment correctly. He tried the same thing again later, at a time he placed as probably the beginning of 2026, and "it just worked." From there, he said, he reached a point where he was shipping to production in five different languages.